**Q: What's the overall debugging process in riv2025-long-horizon-coding-agent-demo?**

The Debugging Guide in that repository (`prompts/DEBUGGING_GUIDE.md`, a prompt for the coding agent in Anthropic's archived AWS re:Invent 2025 demo) calls it the Systematic Debugging Framework. It has seven steps:

1. Stop and analyze with the Think tool, writing out the problem before acting.
2. Do root cause analysis.
3. Debug by problem type, covering frontend, backend and integration issues.
4. Apply the console.log strategy, which covers how and where to log.
5. Consult the common issues and solutions, such as "Port already in use" and "CORS blocked."
6. Follow the 15-Minute Rule, a set of checkpoints for when the agent has been stuck that long.
7. Verify after fixes instead of assuming they worked.